A snapshot in a Claude Managed Agents memory store's history can show who made a change and when, yet have no text, hash, size, or file path. That is the state of a memory version once `content`, `content_sha256`, `content_size_bytes`, and `path` have been cleared and all other fields kept, so the actor and timestamps still serve for auditing. The operation that produces this state is redaction, exposed in the Python SDK as `client.beta.memory_stores.memory_versions.redact`. Memory stores are a public beta feature.